**Re-inviting people to Claude fails because of the domain**

After a OneLogin SSO/SCIM email mismatch is repaired in an Enterprise plan or Console organization, some people may have to be added back. If Claude refuses the invitation on domain grounds, the possible reason is that the organization's domain hasn't been verified in Claude, and Anthropic Support is the team to contact about it. The message that signals this situation reads "Invite domain not allowed."